**How do Claude API webhook type names map to event strings?**

*Given an event string like `deployment_run.failed`, how do I work out the name of its data type?*

Follow the pattern `BetaWebhook<Resource><Event>EventData`, which the Claude API's beta webhook event data types use. The part of the string before the dot supplies the resource, the part after it supplies the event, and each word is capitalized with underscores dropped. That turns `deployment_run.failed` into `BetaWebhookDeploymentRunFailedEventData`. Going the other way, `BetaWebhookAgentArchivedEventData` has `type: "agent.archived"`, and `BetaWebhookSessionRequiresActionEventData` has `type: "session.requires_action"`. These objects are what appears in the `data` field of a `BetaWebhookEvent`, whose declared type is `BetaWebhookEventData`.